More than one `tool_result` block belongs to an async tool call on the Claude Messages API. The application sends the first immediately with `status: "running"`, and another one for the same call later. Both carry the same `tool_use_id`.

First result:

```json
{ "type": "tool_result", "tool_use_id": "toolu_01", "content": "Started job 12. The tests are still running.", "status": "running" }
```

Later result, in a later `user` message:

```json
{ "type": "tool_result", "tool_use_id": "toolu_01", "content": "227 passed, 1 failed: test_login" }
```